What a user asked Claude in Cowork or Claude Code, what Claude answered, and which tools it called with what results can be read after the fact through Anthropic's Compliance API. Prompts arrive as `text` blocks and responses are limited to text. For work on a user's machine, the record covers requests to Claude and its output rather than events on the device itself. This data makes up a session transcript, available for both local and remote sessions.